Suppose a user types a follow-up while a Claude Managed Agents agent is still busy with the previous request. The client can forward it right away, with no logic to hold it until a reply comes back. Events line up and are handled in order, and this works for a session in the `running` state just as it does for one in `idle`. The queue does not apply the same way under `stop_reason: requires_action` or `budget_reached`, where input is limited to settle events.